**`${CLAUDE_PLUGIN_DATA}` in Claude Code plugins**

`${CLAUDE_PLUGIN_DATA}` resolves to `~/.claude/plugins/data/<id>/`, where `<id>` is the plugin identifier with every character other than a letter, digit, `_`, or `-` replaced by `-`. Claude Code creates the directory on first reference and keeps it across plugin updates. It is meant for installed dependencies such as `node_modules`, generated code, and caches. By default, uninstalling the plugin's only remaining installation deletes the directory. It is kept in certain cases, one of which is uninstalling with `--keep-data`.